A hospital network's head of IT rolled out AI assistants to the administrative staff last quarter. Her dashboard shows usage climbing every week, and the board wants to know whether the rollout succeeded. She wonders if the rising chart is her answer.

Anthropic's article "Turning conversation into knowledge: how Slack builds human-agent teams," drawn from a conversation with Slack Chief Product Officer Jaime DeLanghe, says it is not. The article recommends treating usage metrics as a pulse check rather than proof of value. Activity shows that adoption is happening, but it does not show that adoption is working. The article makes the same point about token usage, which "tells you the lights are on": important to know, but not sufficient.

So she can report the chart to the board as evidence that staff have taken up the tools, while keeping it separate from any claim that the tools are delivering results.